`intake-form.md` and `geometry-estimate.md` are two shared contract files used by the `rfq-to-quote` skill in Anthropic's Claude for Manufacturing plugin. The first, at `../../shared/contracts/intake-form.md`, defines the handoff and includes the fields `geometry_path`, `bid_decision_state` and `inquiry_state`. The second, at `../../shared/contracts/geometry-estimate.md`, defines what step 7, the design step, outputs and what Gate 3 moves. Gate 3 is one of the chain's four approval gates.